`tfcompat`, the breaking-change tool in anthropics/terraform-provider-anthropic, reads some of its test values out of attribute descriptions, such as quoted literals, numbers, `Available values` and file paths. As a result, removing such a value from a description can leave a path `uncovered` (the finding kind for a path the tool could not test) in the next pull request. The tfcompat README advises running the changed checkout against itself to check for this.